**Q: I assumed Claude Tag only answers when a human types @Claude. Doesn't that defeat the purpose for alerts that fire while everyone's asleep?**

A person does not have to do the tagging. Two conditions make Claude Tag respond to alerts on its own. First, proactive replies must be on for the channel, which is the Respond automatically setting. Second, your alert integration, the tool that posts paging alerts into the channel, should include @Claude in each alert. With both in place, Claude picks up each paging alert that tags it and replies in that alert's thread with what broke, why and a proposed fix, although nobody on the team has mentioned it.